**The new-hire binder as a model for an AI assistant**

A ski rental chain trains seasonal staff with a binder: a how-to section, a lookup table of boot sizes and a small calculator program for pricing. The developer tried flattening all of it into one prompt, where the calculator was only text.

Agent Skills keep the binder's shape. Claude operates in a virtual machine with filesystem access, so a Skill exists as a directory of instructions, executable code and reference materials, organized like an onboarding guide for a new team member:

```
ski-rental/
  SKILL.md
  REFERENCE.md
  scripts/
    price_rental.py
```

`SKILL.md` holds the main instructions, `REFERENCE.md` holds the size table, and Claude runs the script using bash. This use of the VM environment is what lets Skills provide capabilities beyond what prompts alone can do.